**404 from the Security posture endpoint**

*I put our organization's name into the Security posture URL on the Compliance API and got a 404. What identifier does it actually want?*

A name won't work. In `/v1/compliance/organizations/{organization_id}/security_posture`, the `organization_id` segment has to be the `uuid` of a linked organization, and every other value returns 404. Get the value from the Compliance API's List organizations endpoint: find the linked organization you want, copy its `uuid`, and place that in the path. A correctly formed request path looks like this:

```
/v1/compliance/organizations/91012d09-e48b-438e-a489-1bebfd8fa6f9/security_posture
```

Having the shape of a UUID is not sufficient. A UUID that doesn't belong to a linked organization also counts as another value and produces the same 404.